**Letting Claude read fixture directories during a plugin eval**

A Claude Code plugin test case begins in an empty workspace, yet it may need reference material for Claude to read. List those directories in the case's `case.yaml`, under the `add_dirs` key of the `context` block. In this example Claude gets read access to `resources/`, while `fixture.sh` prepares the workspace, a step that happens only if `claude plugin eval` receives `--scaffold`. The command needs Claude Code v2.1.269 or later.

```yaml
schema_version: "1.1"
name: changelog-from-diff
tags: [smoke]
context:
  scaffold_script: fixture.sh
  add_dirs: [resources]
```